**Decision guide: which `thinking` setting fits which Claude model**

The Claude API has two ways of asking for extended thinking. Adaptive thinking is requested with `thinking: { type: "adaptive" }`. The older manual form sets a token budget through `budget_tokens`. The hashes below use Anthropic Ruby SDK syntax. Start from the model.

| Model | What to send | What happens with `budget_tokens` |
|---|---|---|
| Fable / Mythos 5, 5.1, 5.2 | Adaptive | Removed; 400 if sent |
| Opus 4.7 and later | Adaptive | Removed; 400 if sent |
| Sonnet 5 and later | Adaptive | Removed; 400 if sent |
| Opus 4.6, Sonnet 4.6 | Adaptive | Deprecated |
| Older models | `{ type: "enabled", budget_tokens: N }` | N is at least 1024 and below `max_tokens` |

**May the parameter be omitted?** On Claude Opus 5.6, Claude Sonnet 5.6 and Claude Opus 5.5, yes: thinking is always on and omission equals adaptive. Claude Opus 5 also runs adaptive thinking when `thinking:` is absent. Opus 4.8 and Opus 4.7 behave differently, since a request with no `thinking:` does no thinking there.

**May thinking be switched off?** Claude Opus 5.6, Claude Sonnet 5.6 and Claude Opus 5.5 reject `{ type: "disabled" }` with a 400 whatever the effort level. Claude Opus 5 accepts it provided that effort, the depth setting in `output_config.effort`, is `high` or lower. Combining it with `xhigh` or `max` on Claude Opus 5 returns a 400.